**The agent said it wrote its final output and my Claude Managed Agents session is `idle`, but the file list doesn't show it. Did the write fail?**

It may simply not be listed yet. An output file written at the end of the last turn can show up in the session's file list a few seconds after the status changes to `idle`. Check the list again shortly.

The delay matters most when cleanup follows. Deleting a session in Claude Managed Agents (beta) permanently removes the files it produced along with its filesystem. Make the file list your condition, not the status alone: confirm that each expected file appears, download what you need, and only then delete the session (in Python, `client.beta.sessions.delete(session.id)`).